**Why every MCP request repeats its version and capabilities**

A server implementing Model Context Protocol (MCP) version `2026-07-28` finds the protocol version and the client's capabilities (its declared supported features) inside each incoming request. A tenth request carries this information just as the first did, because the client attaches it every time. Each request therefore stands on its own. The term for this property is stateless: MCP at this version is a stateless protocol made of self-contained requests.